The CopilotKit finance assistant quickstart, found in `managed-agents/copilot-kit-ag-ui` of anthropics/claude-quickstarts, has a prerequisite that concerns the organization rather than the developer's machine: the org must have 30-day data retention. The README gives the reason alongside the requirement, stating that the model `claude-fable-5` is not available under zero data retention.